API tracing for Claude became available on Claude Models on Google Cloud (Anthropic managed) on December 15, 2026. With the `roles/claude.admin` role, you add an OpenTelemetry destination, either in the Claude Console or with the Admin API. The API then exports spans for your requests to that destination.